Complexity errors in Claude structured outputs have three remedies, to be tried in a set order. They apply when a request hits the complexity limits or returns `Schema is too complex for compilation.`

1. Mark only critical tools as strict.
2. Simplify nested structures.
3. Split the work into multiple requests or subagents.

On Claude 5.5 and earlier models, also reduce optional parameters.